**Choosing a base image for single-session sandboxes**

Your base image needs `/bin/bash` to serve as a per-session sandbox in the spawn-script setup of Claude Managed Agents (beta). `curl` has a smaller role: the build uses it to fetch the `ant` CLI, and that is all. Once started, the container takes its session details from environment variables, works through that one session, and then exits. That behavior comes from `ant beta:worker run`, set on the last of these lines:

```dockerfile
WORKDIR /workspace
VOLUME /workspace
ENTRYPOINT ["ant", "beta:worker", "run"]
```